**Six subagents compared: verdicts from the support-desk audit**

On 2026-10-08, an audit of the support-desk example in anthropics/single-agent-loop-kit judged each subagent of a made-up retailer's system. The subagents ended up with four different verdicts.

| Subagent | Verdict | Confidence | Deciding evidence |
| --- | --- | --- | --- |
| orders | merge:shipping | high | Orders precedes shipping in 96 of 96 shipping traces |
| shipping | merge:orders | high | The same pair, seen from the other side |
| returns | fold | high | About 2.7k tokens read per call |
| account | fold | high | About 1k tokens per call |
| diagnostics | as-tool | medium | About 31k tokens read per call |
| claims | keep | high | An outside insurer owns the prompt |

Orders and shipping merge because of coupling. According to the audit's coupling map, shipping never runs without orders right before it, and shipping depends on the tracking id that orders returns.

Returns and account fold because they are small. Returns is a fixed procedure and a policy over three API calls, and nothing in it needs its own context. Account amounts to two lines of prompt over three API calls.

Diagnostics differs in the volume it reads. A call takes in a 900-line log in which about 7 lines matter, and it turns one brief into a five-sentence answer. The audit chose to call it as a tool, and this is the only verdict held with medium confidence.

Claims was decided by ownership. The insurer, Harbor Mutual, requires the claim record to be the customer's own conversation with its agent, and the agent holds a multi-turn exchange with the user. Its prompt is not edited, and both `handoff_to_claims` and `ClaimsSession` remain.